During a trial of an implant, a surgeon finds that one unit has cracked. The clinical engineer beside him asks who must be told and whether the broken piece should be kept.

Protocols drafted by Anthropic's clinical-trial-protocol skill treat fracture or breakage as an event of special interest, meaning an intervention-specific event requiring special monitoring. The device list also includes malfunctions (any failure of the device to operate as intended), migration or displacement, surgical site and device-related infections, need for removal or revision, and device-related thrombosis or embolism.

All events of special interest are reported to the sponsor within 24 hours, with a detailed description, management and outcome documented. Device malfunctions move faster: they go to both the sponsor and the manufacturer immediately, and may require returning the device for analysis, which gives the engineer reason to keep it. The skill's protocols are preliminary and are not FDA approval or regulatory advice.